Generating design variants requires a live CAD connection in the Claude for Manufacturing plugin, either through Autodesk Fusion or through a CAD connector in the `live (custom)` state. A plant lacking both can still produce a trade study, since `trade-study-report` does not depend on it, and can still run `rfq-to-quote`, which omits its design step and lets its hours fall back down the ladder, labelled as such. The skill that cannot do its variant work at all is `design-space-explore`, which instead spells out exactly what it needs.